At a crop insurance cooperative, an agent queries a weather-station service, and each call returns megabytes of hourly readings. The developer who runs the self-hosted Claude Managed Agents server considers that far more than is worth keeping, and has started sketching a proxy to trim every reply.

A setting already covers this. The weather service is connected as a Model Context Protocol (MCP) server, which is a server that gives agents tools for working in another system. The self-hosted server stores up to 8 MiB of a tool result, and `mcp.max_result_bytes` in the MCP server settings controls that amount. Lowering the value makes the server store less.

Two other behaviors are worth knowing here. A response over 8 MiB is refused, and the model reads an error. Long results are also shortened, so the model might read only part of what was stored.